**Two rules for relayed text**

Relayed text, meaning outside text that an application passes to Claude in a `user` message, follows two rules when the application uses async tools on the Claude Messages API. First, the code states where the text came from. Second, the text isn't sent as a `user` message by itself. Both matter because, while a call answered with `status: "running"` is pending, Claude sometimes treats such text as that call's result.